Elena defined a coordinating agent in Claude Code that should hand work to her `test-runner` helper and to nothing else. Her only control so far is a sentence in the agent's instructions asking it not to call other helpers, and she wants the limit in configuration instead.

Claude Code 2.1.33 (February 6, 2026) added support for restricting which sub-agents can be spawned. The restriction uses `Task(agent_type)` syntax in the agent's "tools" frontmatter, the block of settings at the top of the agent definition. Elena puts her helper's type in place of `agent_type`:

```yaml
---
tools: Task(test-runner)
---
```

The entry belongs in the coordinating agent's definition, since that is the agent doing the spawning. This syntax was introduced in 2.1.33, which she can check against `claude --version`.